Why did Mercado Libre bring in Claude Code in the first place?

Mercado Libre wanted its engineers to ship faster, and it saw infrastructure upkeep as the work to hand off. Anthropic's customer case study describes the company as the leading e-commerce and financial technology company in Latin America, operating in 18 countries. It rolled out Claude Code across its engineering organization so that Claude could take on version migrations, dependency patches and test coverage across 40,000 microservices. According to Anthropic's account, the rollout made Mercado Libre's developers more productive.